**I'm new to this. If I give Claude Desktop a standing approval for an Outlook or SharePoint action, can I undo it by disconnecting the Microsoft 365 connector?**

Disconnecting doesn't remove it. A lasting approval for a write tool of the local Microsoft 365 connector, available in Claude Desktop 20.12914.0 or later through choices such as **Allow for all tasks** or **Always allow**, stays when you disconnect the connector. It also stays when you sign in with another account.

That matters because, once the approval exists, text that Claude reads, such as an email, can lead Claude to use the tool again with nobody asked. The tools that accept these approvals include ones that delete mail and files, create mail filters, and make sharing links.